A developer who wants personal Claude Code settings in a shared repository needs a place for them that stays out of git, since the project's `settings.json` is committed. That place is `.claude/settings.local.json`, which exists at project scope only. The gitignoring is tied to a specific event: it happens when Claude Code itself saves a setting to the file. Leave this file out of your commits.